**The Investment Banking plugin for Claude: scope and outputs**

Investment Banking is a plugin in the Claude marketplace, listed at claude.com/marketplace/plugins/investment-banking. Its listing describes it as a set of investment banking productivity tools and names four areas that those tools cover: client and market insights, deck creation, financial analysis, and transaction management.

The listing also states what a user builds with the plugin. There are four kinds of output, all meant for investment banking workflows: deal materials, strip profiles, pitch decks, and merger models.

To show how the plugin is put to work, the listing presents four example uses, each with a name and a sample prompt written as a plain-language request. In the order given, they are:

1. CIM Builder
2. Strip Profile
3. Merger Model
4. Buyer List

The first of these takes its name from the document that it drafts. CIM stands for Confidential Information Memorandum, and the example prompt for CIM Builder spells the term out in full: "Draft a Confidential Information Memorandum for a mid-market healthcare company". That request names the document to be written and then describes the company by its market segment (mid-market) and its sector (healthcare), without giving a company name.

Two of the four example uses, Strip Profile and Merger Model, share their names with outputs in the plugin's description, namely strip profiles and merger models.